A user who asks Claude "what's the datapoint for expense ratio" wants the official name that Morningstar gives to that datapoint. Requests of this kind, where someone wants to find, browse or name a datapoint, are answered from topic-organized buckets of official Morningstar datapoint names. In the Morningstar plugin for Claude, the skill that handles them is called datapoint-finder.